**If I change a claude.ai project's cost code halfway through the quarter, all its earlier spend moves to the new code, right?**

It doesn't. With Claude Enterprise project tags (beta), usage is counted under whichever value the project carried at the moment the usage happened. Suppose a project's `cost_code` tag key goes from `CC-4410` to `CC-2075`. Usage before the change stays under `CC-4410`, and usage after it lands under `CC-2075`.

A report grouped by a tag key combines every project that shares a value. When Market analysis and Contract review both have `CC-4410`, they feed one total, while Hiring plans with `CC-2075` appears in a separate one.